**Q: When Claude Motion gives me an animation, what am I really getting under the hood?**

You get an artifact built from the Motion template. Claude reads your prompt and writes code, and that code animates the elements in the piece: its text, charts, shapes, and images. When you watch it, it plays like a short video, but what Claude produced is code driving those elements. For example, if you ask for an animated comparison of pricing plans, Claude builds code that sets the text and charts of that comparison in motion. Claude Motion is in beta on Team and Enterprise plans.